**What's a rollback-friendly way to decommission a legacy Claude workspace key once its successor is live?**

Use the two stop controls on the API keys page of the Claude Console (`platform.claude.com/keys/api-keys`) in order. A workspace key is the legacy Developer API key type that acts as no one. After the personal or service account key that replaces it is deployed:

1. Disable the workspace key.
2. Confirm that the integration's Claude API requests still succeed.
3. Delete the workspace key.

The disabled state is your rollback window. If requests fail because something still reads the old secret, **Re-enable** turns the key back on while you fix it. Re-enabling is blocked while **Allow creating new API keys** is turned off, so check that setting beforehand. **Delete** is permanent, which is why it comes last.